**Files API and sandbox working directory on a self-hosted Managed Agents server**

The Files API and the sandbox's working directory are the two paths by which data moves on a self-hosted Claude Managed Agents server, which is a server you run yourself with the same API as Anthropic's hosted Managed Agents service. Both paths carry data into a session, and both carry data out of it. A session is a run of an agent in an environment, created from an agent ID and an environment ID.